**`EnterPlanMode` and `ExitPlanMode` in the TypeScript Agent SDK**

`EnterPlanMode` puts the session into plan mode, in which Claude researches and presents a plan before making changes. It has no input fields, so its input is an empty object.

```typescript
type EnterPlanModeInput = {};
```

`ExitPlanMode` is the matching tool that exits plan mode. Its input type, `ExitPlanModeInput`, still lists an optional `allowedPrompts` field, which is deprecated and ignored.